**Q: I want Claude Code to generate the boilerplate for my own MCP server. Is there an official helper, and how do I install it?**

Use the official `mcp-server-dev` plugin, which lets Claude scaffold a Model Context Protocol (MCP) server for you. In a terminal, start Claude Code by running `claude`, then enter this at the Claude Code prompt:

```
/plugin install mcp-server-dev@claude-plugins-official
```

A panel opens. Pick **Install for you (user scope)** to make the plugin available in all your projects. When `Plugin is now active.` appears, installation has finished. These steps are for the terminal; in the VS Code extension or the desktop app, follow the "Install a plugin" instructions instead. To begin building, run the plugin's build skill, `/mcp-server-dev:build-mcp-server`, at the same prompt.